`server_timeout` is the stop reason for a Claude API request that reaches the server timeout, the limit on how long the API works on one request, while the beta feature Resumable Messages is enabled. It arrives in an HTTP 200 response:

```json
"stop_reason": "server_timeout"
```

The stop sometimes comes earlier than the timeout value. Two cases produce a `timeout_error` response instead: the request has no new output, or the API can't stop it cleanly.